**I remember the prompt generator, test case generation and side-by-side comparison all landing in Anthropic's Developer Console as one big release. Am I right?**

They came in two steps, two months apart. The prompt generator was first, on May 10, 2024. It helped a developer guide Claude to generate high-quality prompts tailored to specific tasks.

The other two shipped together on July 9, 2024. One let developers automatically generate test cases for their prompts using Claude. The other was the output comparison mode, which showed the outputs from different prompts side by side.

So your memory holds for the July pair, but the prompt generator had already been in the Developer Console since May 2024.